**How organization policies meet the resources of an EFS setup**

Customer-owned storage in Enterprise Frontier Safeguards (EFS, in beta) keeps a workspace's Sealed Safety Data in a bucket that you own. On Google Cloud, a single Terraform file from the Claude Console, `customer-bucket-setup-gcs.tf`, builds the bucket, an `HSM` Cloud KMS key that encrypts it, custom roles, and grants to Anthropic's accounts, and it prepares the bucket to hold Transcripts and Safety Cases. Your organization's policies have to permit that work. Apart from the IAM sharing constraints, the policies to check fall into three groups.

*The key.* The file creates an `HSM` key, and `constraints/cloudkms.allowedProtectionLevels` must allow `HSM`. A second policy, `constraints/gcp.restrictCmekCryptoKeyProjects`, must allow the project that holds the bucket.

*The bucket.* Location comes first: `constraints/gcp.resourceLocations` has to allow the region that you choose for the bucket. Two Cloud Storage policies with similar names then have different requirements. For `constraints/storage.softDeletePolicySeconds`, the allowed values must include 0. For `constraints/storage.retentionPolicySeconds`, the requirement isn't a value at all: the policy must not apply to this project.

*The path from Anthropic to the bucket.* Three kinds of control can stand between Anthropic's accounts and your storage. If the project sits inside a VPC Service Controls perimeter, it needs an ingress rule that admits Anthropic's accounts to `storage.googleapis.com` from any source. If the organization uses IP filtering, the filtering must not reach those accounts. The same holds for an IAM deny policy.

These checks belong to the first step of the setup, before the bucket is created and tested, and they hold whether you connect the bucket in the Claude Console or through the Admin API.